Three working habits explain why some people get far more from Claude Cowork than others: giving context up front, stating specifically what they want, and recognizing when to stop and hand off. No hidden capability accounts for the difference. That is the position Anthropic takes in the best practices chapter of its Claude Cowork Product Guide, which states that the most successful users "aren't using a secret feature."